The Analytics API in Claude Enterprise, which pulls usage and cost data programmatically, breaks that data down by group. A second group-level view is available in the analytics dashboard, where the Skills view can be filtered by group. The spend CSV works differently, because it lists spend per member. An admin who wants a group view of anything beyond what those two provide must join the CSV to the organization's own group mapping.